Resolution to Grade ≤1 or baseline ends a standard treatment hold, and failure to resolve within the protocol's stated maximum hold ends the intervention permanently. Four situations start such a hold: toxicity unmanageable with supportive care, named organ toxicities at lower grades, symptomatic or clinically significant Grade 3 events, and any Grade 4 event, with specific exceptions like laboratory abnormalities that have no clinical sequelae. Claude is given these rules as the general toxicity management guidelines for Section 6.2, Dose Modifications, in the clinical-trial-protocol skill from the anthropics/healthcare repository.